Before citing a prompt fix in her conference talk, a developer advocate wants to know whether anyone tested it or merely wrote it down.

For the CDK-first flow in Anthropic's riv2025-long-horizon-coding-agent-demo, the project's CLAUDE.md marks the status as VERIFIED on 2026-02-26. That flow, introduced in commit `3744400`, makes the agent deploy infrastructure, wait, and then wire up the frontend. A live agent run confirmed each step: the agent committed CDK code and stubs first, polled SSM deploy-state (the record of deployment status), wrote full handlers after deployment succeeded, and created `frontend/.env` with `VITE_API_URL`. The configuration recorded for that date lists the model `us.anthropic.claude-opus-4-6-v1`. She should present this as the project's own report of a live run, and note that the repository is now archived and unmaintained.